**PreToolUse hook approvals in auto mode**

A `PreToolUse` hook in a settings file or a plugin's `hooks/hooks.json` can approve a tool call that the classifier would block in Claude Code's auto mode, where a classifier reviews actions instead of you. For example, if the hook returns `"allow"` for an `rm -rf` command, the command can run without the classifier's approval. To let auto mode decide on the calls your hook doesn't deny, have the hook exit 0 with no output instead of returning `"allow"`:

```bash
exit 0
```